Translating a very long machinery maintenance manual in one pass needs a bigger response than the localization tool's live requests can return. The developer works around it by requesting the translation in halves and joining them. Nobody is waiting on the result in real time.

The 128K-token maximum output of Claude Opus 4.8 is the synchronous Messages API limit. On the Message Batches API, a beta raises the ceiling to 300k output tokens when the request carries the `output-300k-2026-03-24` beta header. The supported models are Claude Opus 5.5, Claude Opus 5, Claude Sonnet 5.5, Claude Sonnet 5, Claude Haiku 5.5, Claude Opus 4.8, Claude Opus 4.7, Claude Opus 4.6 and Claude Sonnet 4.6. The developer submits the manual as a batch request with that header and one of those models. The higher limit applies to batches only and requires the header.